Python SDK 1.0, the 1.0 release of Anthropic's SDK for Python, requires Python 3.10 or later. A project running on an older interpreter, such as Python 3.9, does not meet that requirement and has to move to a newer Python version to use it. The version requirement is one of several changes in this breaking release, which Anthropic advises checking before an upgrade.